A biostatistician only needs the statistics part of a draft protocol and would prefer the shorter file it was first written in. He worries that merging everything into one document has deleted the separate pieces.

The pieces remain. Step 5 of the clinical-trial-protocol skill, found in the anthropics/healthcare GitHub repository, concatenates three section files into `waypoints/protocol_complete.md` and preserves all three:

- `waypoints/02_protocol_foundation.md` holds Sections 1-6.
- `waypoints/03_protocol_intervention.md` holds Sections 7-8.
- `waypoints/04_protocol_operations.md` holds Sections 9-12.

Statistical Considerations is Section 10, so he opens `waypoints/04_protocol_operations.md`. A colleague reviewing the study intervention, which is Section 7, would open `waypoints/03_protocol_intervention.md`, and someone checking the study population in Section 6 would use the foundation file.